Personal rules for a Claude Cowork message sweep, like the channels that count and the messages to leave out, can be kept so that later sweeps of Slack, Teams and Gmail follow them. After explaining those rules in a few minutes of conversation, the user asks Claude to save the task as a skill: "Make what we've done in this task so far into a skill called /message-sweep." Reviewing the result comes next, along with saving it in case Claude has not.